**Questions about Claude Mythos models and the browser use tool**

The browser use tool lets Claude navigate, read, and act on webpages in a browser that your application runs. Each hosting platform has its own model list for the tool, and the Claude Mythos models vary noticeably from list to list.

*Can a Claude Mythos model drive a browser on Amazon Bedrock (bedrock-runtime)?*
Two of them can. Claude Mythos 5.2 and Claude Mythos 5.1 both support the browser use tool there through the Messages API.

*Does that extend to Claude Mythos 5?*
It does not. Claude Mythos 5 is absent from the bedrock-runtime list. The platform listed as plain Amazon Bedrock has a separate list, and that one does include Claude Mythos 5, so check which of the two you are calling.

*What else does bedrock-runtime support?*
Thirteen models in all. Alongside the two Mythos models are Claude Fable 5.2, Claude Fable 5.1, and Claude Fable 5; Claude Opus 5.6, Claude Opus 5.5, Claude Opus 5, and Claude Opus 4.8; Claude Sonnet 5.6, Claude Sonnet 5.5, and Claude Sonnet 5; and Claude Haiku 5.5.

*Does Claude Platform on AWS offer the same Mythos models?*
No Claude Mythos model of any version is listed for the browser use tool on Claude Platform on AWS. Claude Mythos 5.2 and Claude Mythos 5.1 appear for bedrock-runtime but not here.

*And Microsoft Foundry (hosted on Azure)?*
That list has no Mythos model either. It also leaves out every Claude Fable model and Claude Opus 5.6.